**`registration_endpoint` and `client_id_metadata_document_supported` in Claude connector metadata**

These two fields in the OAuth authorization server metadata indicate how clients are registered for a Claude Model Context Protocol (MCP) connector. A `registration_endpoint` corresponds to DCR (Dynamic Client Registration). The CIMD (Client ID Metadata Document) approach is advertised like this:

```text
"client_id_metadata_document_supported": true
```

The metadata should contain one or the other. The exception is a connector that uses pre-registered credentials, which doesn't need either field.